**Briefing: the compensation framework behind /comp-analysis**

*Purpose.* The comp-analysis skill ships in the `human-resources` plugin of Anthropic's GitHub repository anthropics/knowledge-work-plugins. It handles benchmarking, band placement and equity modeling, and it measures pay against market data to support hiring, retention and equity planning. Its framework has two parts: what pay is made of, and what makes pay vary.

*What pay is made of.* The skill divides total compensation into four components.
- Base salary is the cash compensation.
- Equity takes the form of RSUs (restricted stock units), stock options or other equity.
- Bonus includes the annual target bonus and the signing bonus.
- Benefits include health, retirement and perks, and the skill flags them as harder to quantify.

*What makes pay vary.* Five key variables are named.
- Role means function and specialization.
- Level spans IC (individual contributor) levels and management levels.
- Location brings geographic pay adjustments.
- Company stage distinguishes startup, growth and public companies.
- Industry distinguishes tech, finance and healthcare.

*Advice to users.* Two of the skill's tips match these two lists. On components, it recommends looking at total compensation and not only at base salary, since a complete picture includes equity, bonus and benefits. On variables, it singles out location and tells users always to specify one when benchmarking. The skill's reason is that "SF vs. Austin vs. London are very different."